"To reduce churn and increase retention, we need to listen to our customers. They're crucial for gauging developers' use of AI, which informs our enterprise offerings." That reasoning explains why Sourcegraph wanted to close what had been a disconnect between its community and its product team. The speaker, quoted in Anthropic's case study of how Sourcegraph used Claude on community feedback, was Justin Dorfman, the company's Open Source Community Manager.